Once a provider's browser driver object exists, handing it to Claude means passing that very object to the SDK tool runner, which runs the agentic loop. With the beta browser toolset in Anthropic's TypeScript SDK, where `browser` is the driver instance:

```typescript
const runner = client.beta.messages.toolRunner({
  model: "claude-opus-5-6",
  max_tokens: 1024,
  tools: [browser],
  messages: [{ role: "user", content: "Open example.com and tell me its heading." }]
});
```

The instance goes straight into the `tools` list. Python does the same through `tools=[browser]` on `client.beta.messages.tool_runner(...)`.